**Reading a GitHub Actions identity token claim by claim**

Before writing an Anthropic federation rule, look at the data it is matched against. In Workload Identity Federation (WIF), a GitHub Actions run offers a signed token in exchange for a short-lived access token to the Claude API, and the rule compares that token's claims to decide whether the run can authenticate. A push to main decodes to:

```json
{
  "iss": "https://token.actions.githubusercontent.com",
  "sub": "repo:your-org/your-repo:ref:refs/heads/main",
  "aud": "https://api.anthropic.com",
  "repository": "your-org/your-repo",
  "repository_owner": "your-org",
  "ref": "refs/heads/main",
  "sha": "abc123...",
  "workflow": "CI",
  "actor": "octocat",
  "event_name": "push"
}
```

After the issuer, subject and audience come claims that describe the run: `repository`, `repository_owner`, `ref`, `sha`, `workflow`, `actor` and `event_name`.

The `sub` claim packs the repository and the trigger into one string. Its start, `repo:<owner>/<repo>:`, stays the same for a given repository, while its tail changes:

| Kind of run | Full `sub` |
|---|---|
| Push to a branch | `repo:<owner>/<repo>:ref:refs/heads/<branch>` |
| Pull request | `repo:<owner>/<repo>:pull_request` |
| Environment-gated deployment | `repo:<owner>/<repo>:environment:<name>` |

This variation matters for the rule's `subject_prefix`. If the rule serves one kind of run, spell out the tail and stay as specific as the workload allows. Only when one rule must span multiple event types from a repository should the prefix become `repo:your-org/your-repo:*`, and then it goes together with a `claims.ref` constraint:

```json
"match": {
  "subject_prefix": "repo:your-org/your-repo:*",
  "audience": "https://api.anthropic.com",
  "claims": {
    "repository_owner": "your-org",
    "ref": "refs/heads/main"
  }
}
```